Remediation in Claude Security, the beta scanner for Claude Enterprise, should start from the most severe issues and proceed down the list. For every open issue, a reviewer can see what type of vulnerability it is, how severe it is, which file and line it affects, and a description, along with supporting evidence, reasoning, and a proposed fix. If something is unclear, the Project's chat lets the reviewer ask Claude about it. All of these open items appear on the Project's Findings tab.